**Our worker process got redeployed while a Claude Managed Agents session was still running. The new Java process needs to catch up without printing anything twice. What's the overall approach?**

Combine the two ways of reading session events: the stored history and the live server-sent events (SSE) stream. With the Anthropic Java SDK, where Managed Agents sits under `client.beta()`, you list the session's past events first and record their ids in a set. After that, you tail the live stream and skip every event whose id is already in the set. Open the stream before you list the history, so that live events buffer in the meantime. While catching up, answer paused tool calls as usual, including any `ask` in the history that has no confirmation and no result.